**Something odd turned up in one of our agent's memories. Can I find out who or what wrote it?**

Yes, by looking at the memory's versions. Claude Managed Agents memory stores (public beta) record an immutable snapshot, called a memory version (`memver_...`), for every mutation, and each snapshot carries a `created_by` field. That field is an actor object whose `type` is one of `session_actor`, `api_actor` or `user_actor`.

Redaction is attributed as well. Redacting a version scrubs its content while leaving the audit trail in place, and afterward the version gains two more fields: `redacted_at` and `redacted_by`. You can therefore see who made a change and, separately, when it was scrubbed and by whom.